When a nonprofit tells staff how Claude handles its data, the wording depends on the plan. Both Team and Enterprise policies state that the Primary Owner can export all conversations. An Enterprise policy adds that the organization's compliance tools can reach those conversations as well, and Claude Academy's policy template marks that addition as applying on Enterprise. The means by which those tools get access on Claude Enterprise is the Compliance API.